**Runbook: withdrawing the advisor when a conversation has spent its allowance**

Scope: agents on the Claude Messages API that use the beta advisor tool (`advisor_20260301`, header `advisor-tool-2026-03-01`), through which an executor model gets guidance from a more capable advisor model. A budget that spans a whole conversation is enforced in your own client.

1. **Keep a tally.** Count advisor calls for each conversation.
2. **Drop the tool at the limit.** Once the tally reaches your cap, send later requests without the advisor entry in `tools`:

```python
if advisor_calls >= budget:
    tools = [t for t in tools if t.get("type") != "advisor_20260301"]
```

3. **Leave the history alone.** Earlier `advisor_tool_result` blocks can stay in the messages, and no cleanup pass is needed.
4. **Guard against the 400.** A client that sends earlier thinking blocks back can get a 400 error after removing the tool. Set `prefix_mismatch_behavior` to `"drop_block"` to prevent it.

Three related settings affect how much the allowance costs and how fast it runs down.

- **Length per call.** Counting calls says nothing about their size, and advisor output is the advisor's main expense. The top-level `max_tokens` does not restrain that output; a hard bound needs `max_tokens` inside the advisor tool definition. Managed Agents has no such option on its `advisor` setting.
- **Caching.** Enable `caching` only where three or more advisor calls are expected. A conversation budgeted for two calls should leave it off.
- **Effort.** At lower effort the executor may consult the advisor less often. Compare effort levels on your own models and tasks, both with the advisor and without it.